**Decision guide: matching a request to a Kane CLI Agent Tests skill**

The skills in Kane CLI Agent Tests, a testing plugin in the Claude marketplace, each have a description that begins "Use only when the user asks". The user's request therefore decides which skill applies. This guide covers four of them.

**Is the request for new tests?** If the user asks to add, write or generate end-to-end, UI or browser tests, and the acceptance criteria (the conditions that the tests are to check) have been approved, the skill is `kane-write-e2e`. It writes in whatever the repo already uses, for example idiomatic Playwright or Cypress.

**Is the request to run or check tests?** When the user asks to run, execute, verify or check end-to-end tests, agent tests or the criteria in `tests/kane/`, the skill is `run-kane-tests`. Tests written in the repo's own framework are run with the repo's own runner.

**Is something failing?** A request to fix, debug or triage a failing or flaky test points to `kane-failure-triage`, provided that the test is an end-to-end, UI, browser, Playwright, Cypress or Kane CLI test. A red build caused by such a test also qualifies. The skill classifies the failure first.

**Is the request for a record of testing?** The skill `kane-pr-evidence` has two conditions. The user must ask what was tested or ask for the testing section of a pull request description, and tests must have been run in the same session. The skill writes a short "Tested" section that includes the acceptance criteria.